A temporary lack of scan results and a scan that never ran look the same on one plugin version in the Claude Plugins API. To separate them, wait a few minutes and re-read the version; a changed result settles the matter. Failing that, list the plugin's versions and use any different result shown for it. A lack of results marks all scanned versions, including `completed` ones, so a sibling without the mark shows that this version needs a new scan. The mark is the reason `scan_unavailable`, written with hyphens under the `ce-plugins-2026-09-01` beta.